**Code session variables and plugins after a copy in Claude Desktop on 3P**

When an administrator moves Claude Desktop on third-party (3P) data to a new device by copying the user's folders, Code sessions and plugins still need setup. The user enters the environment variables for Code sessions again and takes the values from their original source, because the app masks saved values. For plugins, the user adds any keys, sign-ins, or settings that each one needs, and sets command permissions.